# Worked Example: Translating a Whole Novel with Claude Sonnet 4.6

A publisher wants a long novel translated in a single request. Assume the manuscript measures 200K input tokens and that the translation will run to about 200K output tokens.

**Step 1: check the input.** Claude Sonnet 4.6 has a 1M-token context window, so 200K tokens fits. The model takes text and images as input and returns text.

**Step 2: check the output.** On the synchronous Messages API, Claude Sonnet 4.6 stops at 128K output tokens, which is short of the 200K needed. The Message Batches API raises the ceiling to 300K output tokens as a beta feature, enabled with the `output-300k-2026-03-24` beta header. The job therefore goes through a batch with that header.

**Step 3: price it.** Base prices are $3 per million input tokens and $15 per million output tokens, and Batch API requests take 50% off both.

- Input: 0.2 × $3 × 0.5 = $0.30
- Output: 0.2 × $15 × 0.5 = $1.50
- Total: $1.80

**Step 4: re-estimate before trying another model.** The same header works in batches for Claude Opus 5.5, Opus 5, Sonnet 5.5, Sonnet 5, Haiku 5.5, Opus 4.8, Opus 4.7 and Opus 4.6. Word-to-token ratios do not carry over automatically, though. The current tokenizer arrived with Claude Opus 4.7 and fits roughly 555k words (about 2.5M Unicode characters) into 1M tokens. Models before it fit about 750k words, a ratio at which 200k tokens is roughly 150k words. By these rough ratios, a 150k-word book is nearer 270K tokens on the current tokenizer.